Anthropic learns where to send a Claude Managed Agents workload authorization grant (a short-lived agent JWT, in beta by request) by reading the metadata defined by MCP authorization, and it picks the first entry if your protected resource metadata names several authorization servers. That server's metadata must list `urn:ietf:params:oauth:grant-type:jwt-bearer` under `grant_types_supported`. Announcing support for the grants themselves is optional, and it's done by adding `urn:ietf:params:oauth:grant-profile:wag` to `authorization_grant_profiles_supported`.